The `type` field of `DeletedRBACGroupMember` states the deleted object type, and for RBAC Group Members its value never varies: it is always `"rbac_group_member_deleted"`, which is also its default. The Claude API returns this object from Remove RBAC Group Member, the DELETE endpoint that takes a User out of an RBAC Group, alongside the `rbac_group_id` and `user_id` fields.

```json
"type": "rbac_group_member_deleted"
```

That endpoint belongs to the RBAC Groups API, which only Claude Enterprise organizations can use.